**Comparing the three leaf workers of Model Builder**

The Model Builder managed-agent template in anthropics/financial-services splits its task across three leaf workers, the subordinate workers that each receive a fixed set of tools and connectors. Since the agent's inputs come from trusted MCPs (Model Context Protocol data connections), the split serves two aims: isolating the artifact and verifying it again after it is made.

| Leaf worker | Tools | Connectors | Holds `Write` |
|---|---|---|---|
| `data-puller` | `Read`, `Grep` | CapIQ, Daloopa (read-only) | No |
| `builder` | `Read`, `Write`, `Edit`, `Bash` (sandboxed) | None | Yes |
| `auditor` | `Read`, `Grep` | None | No |

**By connectors.** `data-puller` stands apart, as the one worker connected to CapIQ and Daloopa, and both connections are read-only.

**By ability to write.** Here `builder` is the exception. The template gives `Write` to exactly one worker, and `builder` is also the only one with `Edit` and `Bash`, the latter sandboxed. It writes `./out/model.xlsx` and does so without any connector.

**By toolset.** `data-puller` and `auditor` carry an identical pair of tools, `Read` and `Grep`. They differ in connectors and in purpose. The `auditor` has no connectors, and its job begins once `builder` has written `./out/model.xlsx`, when it re-checks the model's ties and balances.

The only tool common to all three is `Read`. No worker combines a data connector with the `Write` tool.